The example escalation table in the reconciliation skill of Anthropic's finance plugin has a row for the trigger "Unreconciled difference". Its threshold is "Any amount", and its escalation reads "Cannot close — must resolve or document". Other rows in the table start at figures such as $10,000 or 60 days, but this row sets no minimum. The skill describes the table's thresholds as illustrative, to be set by each organization according to its materiality level and risk appetite.